**Adaptive thinking and extended thinking**

Adaptive thinking is the Claude Platform mode in which Claude itself decides, request by request, whether to think and how much. Extended thinking is the manual mode: the developer sets a fixed thinking token budget, `budget_tokens`, on each request. Both are modes of thinking, the feature in which Claude reasons through a problem in thinking blocks ahead of its answer. Turning off thinking yields an answer with no up-front thinking, and it is available only on the models that allow it.